Working in the Claude Code terminal, a data engineer named Tomasz has connected a server that may need his input in the middle of a task. He wonders whether he has to watch for those questions or call them up himself, and where he can learn to respond.

These questions are MCP elicitation requests, sent when a Model Context Protocol (MCP) server pauses a call to ask for input with a form or a link. The Claude changelog states that in the Claude Code terminal they appear on their own when a server sends them, so Tomasz does not need to fetch them. For instructions on answering, the changelog points to the elicitation request docs. It also illustrates the terminal view: a server requesting input through a filled form with Accept and Decline.